**Same Files API, different sandbox behavior**

Two operators both turn on the Files API (preview) for self-hosted Claude Managed Agents, yet attached files appear in the sandboxes of only one of them. The first runs Docker Compose, where nothing more is required. The second runs Kubernetes, where moving files into and out of sandboxes takes an additional step called turning on copying. A third operator who launches workers by hand is in another position again, and has to find some other way to transfer the data.